`packages` carries a prerequisite in a Claude Managed Agents environment that uses `limited` networking, the deny-by-default policy: `allow_package_managers` must be `true`. Otherwise the request fails with a 400. Adding the package registry to `allowed_hosts`, the list of permitted hosts, is not enough to satisfy the requirement. The JSON `networking` block needs the flag itself:

```json
{"networking": {"type": "limited", "allow_package_managers": true}}
```